# Worked example: two companies and the Claude Marketplace

Consider two hypothetical companies that both take an interest in the Claude Marketplace, which Anthropic describes as featuring Claude-powered tools for enterprise customers. They want different things from it, and so they take different first steps.

**Company A wants a tool.** It is an enterprise customer, and it has an existing Anthropic spend commitment, that is, a commitment already in place to spend with Anthropic. One of its teams would like a Claude-powered solution from a partner. Because the commitment already exists, Company A can put some of it toward partner solutions of that kind. Its first move is to get in touch with its Anthropic account team. When planning, it keeps in mind that Anthropic's wording covers "some of" a commitment, and it does not assume that the whole amount can be used this way.

**Company B has a tool.** It has built a Claude-powered product and would like to sell it on the Marketplace. Anthropic points would-be sellers to a separate action, which is to apply as a partner. Company B therefore submits a partner application.

The two cases show both sides of the Claude Marketplace. Enterprise customers are the audience for the Claude-powered tools it features, and those holding an existing commitment start with their account team. Companies looking to sell begin by applying as partners.